`event_start` is the event a Claude Managed Agents (beta) stream emits when a previewed event begins, on a connection that opted in with the `event_deltas[]` query parameter. Its `event` object holds the type and `id` of the upcoming event:

```json
{
  "type": "event_start",
  "event": {
    "type": "agent.message",
    "id": "sevt_01abc..."
  }
}
```